Customer-owned storage is a feature of Enterprise Frontier Safeguards (EFS), which is in beta. It keeps a workspace's data in a bucket that lives in the customer's own cloud account, and that bucket takes the place of Anthropic-managed storage for the data. The bucket can be an Amazon S3 bucket or a Google Cloud Storage bucket, and the customer is the one who creates it.